**Which stop reasons should my idle handler expect after a stop? I've only coded for `retries_exhausted`.**

Handle more than that. After a stop in a Claude Managed Agents session (beta) with async tools, a thread that receives no message goes idle once every script has either ended or needs an answer. An error that comes as the thread starts to run again is the exception to that timing. The reason on the idle event depends on what remains:

* A call waits on you: `requires_action`.
* No script is open: the stop's own reason, such as `budget_reached` or `retries_exhausted`.
* No script is open after a refusal: possibly `end_turn`.

An `end_turn` therefore doesn't prove that the turn finished normally.